**Controlling the length and the shape of Claude's output in C#**

Two questions arise whenever a program consumes Claude's text: how much the model may write, and what form the text takes. The Anthropic C# SDK answers them with separate properties on a request.

Length is governed by `MaxTokens`. For an output of up to 128k tokens, a developer sets the property on `client.Messages` and sends the request by the streaming path:

```csharp
MaxTokens = 128000,
```

No additional switch is involved on Claude 4+ models, where 128k output is native. An `output-128k-*` beta header is unnecessary on those models, and so is the beta namespace. The types in `Anthropic.Models.Messages` are sufficient, and the call has no reason to move to `client.Beta.Messages` on account of its length.

Shape is a different matter, because one technique is closed off on many models. Prefilling means placing an `AssistantMessageParam` last in the input, so that the assistant's message is already begun. The following models do not support it:

- Fable 5, 5.1 and 5.2
- Mythos 5, 5.1 and 5.2
- Opus 4.6 and later
- Sonnet 4.6 and later
- Claude Haiku 5.5

A request to any of them that ends with an assistant message returns a 400. The replacement is structured outputs, configured through `OutputConfig.Format`.

Consider a program that asks `claude-opus-5-6` for a very long product catalog in a fixed format. Its request sets `MaxTokens = 128000`, streams, and carries no `output-128k-*` header. Its input does not finish with an `AssistantMessageParam`, and the required format is declared in `OutputConfig.Format`.